# Handover note for the incoming owner of our MCP tunnels

You are taking over the tunnels that carry Claude Platform traffic to the MCP servers in our private network. MCP tunnels on Claude Platform are a research preview, and trying them requires requesting access.

**Your role.** Confirm that you hold the admin role in our organization. Creating and archiving tunnels, rotating the token and managing certificates all depend on it. Teammates with the developer role can open the MCP tunnels page and read tunnel details, but they can change nothing there, so every archive request will come to an admin.

**Where to look.** Bookmark `platform.claude.com/workspaces/default/resources/mcp-tunnels`, the MCP tunnels page in the Claude Console. Tunnels are workspace-scoped: each one belongs to whichever workspace was selected in the Console at creation. Our staging and production tunnels were created in different workspaces, so check the workspace picker in the sidebar before acting on a row.

**Where the stack runs.** A tunnel in the Console carries no traffic until the tunnel stack is running inside our network and has dialed in with the tunnel token. We run Kubernetes, so the stack is installed with the Anthropic Helm chart.

**Retiring a tunnel.** When a service is shut down for good:

1. Go to the MCP tunnels page.
2. Use the sidebar workspace picker to select the workspace that holds the tunnel.
3. Open the row menu for that tunnel.
4. Select **Archive**.

Read the tunnel name twice before step 4. Archiving is permanent, and the tunnel stops accepting connections the moment it is archived.